# Architecture Decision Record: Claude Fable 5.2 as Reader or as Orchestrator

**Context.** A code corpus larger than one context window has to be processed in parts on Claude Managed Agents, and the team has chosen Claude Fable 5.2. Its role is still open. Anthropic's internal defect-search benchmark tested both roles, ten runs per configuration, before the model's release.

**Option 1: reader.** Claude Fable 5.2 handles each part in its own session and receives the findings so far. A final session assembles the results.

**Option 2: orchestrator.** Claude Fable 5.2 runs at `high` effort with `multiagent_20261001` multiagent orchestration. It calls a single predefined subagent once for each part, with up to 25 running at a time, and inline agents and dynamic workflows stay off. This option also ends with an assembly session, which uses no subagents.

**Evidence.**

| Configuration | Mean F1 | Cost per run (USD) |
| --- | --- | --- |
| Orchestrator, Claude Sonnet 5.5 subagents | 0.833 | $165 |
| Reader at `low` | 0.866 | $357 |
| Reader at `high` | 0.909 | $563 |

The orchestrated design scored under the reader design at all three effort levels. Its largest deficit was 7.5 points, against `high`, in exchange for a 71% lower cost.

A second yardstick is Claude Opus 5.5 alone at `medium`. As a reader, Claude Fable 5.2 beat it by 3.9 points at `low` for 1.8 times the cost, and by 8.2 points at `high` for 2.8 times the cost.

**Decision.** Use Option 1, because the team selected Claude Fable 5.2 for its higher score, and the benchmark showed that score only when the model processed the parts itself. Start at `low`. Option 2 remains the fallback if the cost per run must drop below $357.